Priya manages desktops for an architecture practice and has spent an afternoon copying hostnames from Anthropic's documentation tables into a spreadsheet. The firewall team wants one clean file, and she isn't sure which rows apply to her setup of Claude Desktop on third-party (3P).

The app can build the file for her. She opens the in-app configuration window and goes to the **Egress** section, which computes the firewall allowlist from the current settings and can export it as a text file for the firewall team.

If the exported list disagrees with the documented host tables, she goes by the exported list for the app version that she exported it from. The export is still only the first step. Some hosts have to be added by hand where they apply, such as those that a credential helper script calls and those for certificate checks on Windows devices.